Google Cloud (Anthropic managed) exposes the beta Run Deployment Now endpoint on `claude.googleapis.com`. The project and workspace are part of the URL, followed by `/invoke` and the deployment path:

```bash
curl https://claude.googleapis.com/v1/projects/$ANTHROPIC_GOOGLE_CLOUD_PROJECT/locations/global/workspaces/$ANTHROPIC_GOOGLE_CLOUD_WORKSPACE_ID/invoke/v1/deployments/$DEPLOYMENT_ID/run \
    -X POST \
    -H 'Content-Length: 0' \
    -H 'anthropic-version: 2026-10-21' \
    -H 'anthropic-beta: managed-agents-2026-04-01' \
    -H "Authorization: Bearer $(gcloud auth application-default print-access-token)"
```

The bearer token comes from `gcloud auth application-default print-access-token`, and the POST has an empty body.